**Backing up past a turn that broke the session**

Marisol is halfway through migrating a game's save system with Claude Code when a request fails with `API Error: 400 orphaned tool_result in conversation history`. She doesn't want to start over and explain the whole project again.

This is a tool use or thinking block mismatch, meaning the blocks in the conversation history no longer line up with what the API expects. Claude Code's checkpoints let her keep the earlier part of the conversation. She runs `/rewind`, or presses Esc twice, picks a checkpoint from before the corrupted turn, and continues from there.

The model she uses changes the order of steps. On Opus 4.7 or Opus 4.8 she should update first:

```bash
claude update
```

Claude Code versions before v2.1.156 can trigger this error during normal tool use with those two models, and on those versions `/rewind` doesn't clear it.